To get a picture into a request for Claude on Google Cloud's Vertex AI, an application has to embed the image data itself in the message as text. The Claude Academy course on Vertex AI allows one method for this and no other: base64 encoding. That is why the `source` object of an image block declares the type `base64` and carries the encoded string, named `image_bytes` in this Python fragment:

```python
"source": {
    "type": "base64",
    "media_type": "image/png",
    "data": image_bytes,
}
```